**Queued jobs fail with "revoked" right after our scheduled token refresh**

*Each job stores the customer's access token when it's enqueued. After the refresh runs, older jobs get 401s from the Claude API, yet the customer says they changed nothing.*

Your refresh caused it. In the linked billing beta, refreshing a customer's OAuth tokens revokes the earlier access token, and requests that still carry it get 401 `authentication_error`. Have each job read the newest token when it runs.

For the same reason, the word "revoked" in `error.message` isn't enough to show that the connection has ended. The connection is the record tying the customer's Claude organization to your user profile. Relink only if the profile shows **Unlinked**, you have no refresh token, or refreshing returns `invalid_grant`.